**Cyber Verification Program alongside EFS on Amazon Bedrock**

*We're partway through setting up Enterprise Frontier Safeguards on Bedrock and also want to use the Cyber Verification Program. Anything to do first, or can I just carry on?*

There's one check to make. Before using the Cyber Verification Program, look up what the program needs on Amazon Bedrock in particular, and compare that with your setup. Anthropic's page "Enterprise Frontier Safeguards on Amazon Bedrock" links to those platform requirements.

For Enterprise Frontier Safeguards (EFS) itself, keep working on the AWS side. EFS on Bedrock is in beta, and both access and setup go through AWS instead of the Claude Console.